A fundraising director at an animal shelter keeps donations in one place and campaign spending in another. His question, which campaigns brought in more than they cost, needs both sets of numbers side by side.

Coupler.io, offered as a plugin in the Claude marketplace on claude.com, lists a feature for this called "Blend data across sources." According to the listing, users can combine data from multiple sources and interact with it directly in their AI chat. A related feature, "Turn your data into dialogue," is described as a way to "analyze, explore, and automate insights directly in Claude."

Going by those descriptions, the director would combine the two sources through Coupler.io and then put his question to Claude in the chat, exploring the combined data in the same conversation.